A fifth-grade math teacher asks Claude for a quick check on fractions before tomorrow's lesson. She receives a student handout and a teacher guide with no commentary about proofreading, and she wonders whether anything was reviewed at all.

The k12-check-for-understanding skill, in Anthropic's GitHub repository anthropics/k12-teacher-skills, places a review before delivery. Its reference file `references/verification.md` is meant to be read in full at Step 6, once both files are written and before either is shown to the teacher. It tells Claude to run two gates on every item. Gate A tests that there is exactly one defensible answer, and Gate B tests that each wrong choice is one a student's reasoning reaches. A failing item is fixed and the files are rewritten first. The silence is deliberate, because the instructions allow no narration and no "I checked and found…".